**`organization_id` on Get Connector Request**

`organization_id` is an optional string query parameter of the Claude API's Get Connector Request endpoint (`GET /v1/organizations/connector_requests/{directory_connector_id}`), in the beta Connectors API for Claude Enterprise organizations. It serves keys with the `read:compliance_org_data` or `read:org_audit` scope that were created for all of a parent organization's linked organizations. With such a key, the parameter names a child organization of that parent to read instead of the organization the key was created in. Either the organization's UUID or its `org_`-prefixed ID is a valid value.